**Verifying that a skill's outputs are correct**

Correct output from a Claude skill is confirmed by checking that its results are valid, that its API calls succeed, that errors are handled and that edge cases are covered. One way to write such a check is Given/When/Then: given the project name "Q4 Planning" and 5 task descriptions, when the skill executes its workflow, then the project exists in ProjectHub, 5 tasks have correct properties and are linked to it, and no API errors occur. Anthropic's Complete Guide to Building Skills for Claude uses this example to illustrate functional tests.